# Design note: setting `X-Api-Key` by hand in TypeScript, C#, Go and Java

**Problem.** Our gateway reads `X-Api-Key`, but Anthropic's SDKs for Claude API version `2026-10-21` put the API key in `Authorization: Bearer <key>`. Until the gateway changes, clients in these four languages set the header at construction. Each also has to avoid sending a credential in `Authorization`, and the mechanism differs by SDK.

**TypeScript (v1)** keeps `apiKey` and nulls the header, which prevents the key from appearing there too.

```typescript
const client = new Anthropic({
  apiKey,
  defaultHeaders: { "X-Api-Key": apiKey, Authorization: null }
});
```

**C# (v13)** nulls the credential options. This keeps a credential picked up from `ANTHROPIC_API_KEY` or `ANTHROPIC_AUTH_TOKEN` off the request, while `ExtraHeaders` carries the key.

```csharp
AnthropicClient client = new(
    new ClientOptions
    {
        ApiKey = null,
        AuthToken = null,
        ExtraHeaders = new Dictionary<string, string> { ["X-Api-Key"] = apiKey },
    }
);
```

**Go** deletes the header. `option.WithHeaderDel` ensures that a key discovered in `ANTHROPIC_API_KEY` isn't sent alongside the hand-set one.

```go
client := anthropic.NewClient(
	option.WithHeader("X-Api-Key", apiKey),
	option.WithHeaderDel("Authorization"),
)
```

**Java** leaves out the builder's `apiKey` call and uses `putHeader` in its place.

```java
AnthropicClient client = AnthropicOkHttpClient.builder()
    .putHeader("X-Api-Key", apiKey)
    .build();
```

**Summary of suppression.** TypeScript sets a header to `null`, C# sets two options to `null`, Go removes a header, and Java skips a method call. The Claude API takes the key in either header, so requests built this way remain valid once they pass the gateway.